An upgrade is the expected fix when a bug in an old release of its JSON library affects the Anthropic Java SDK and the SDK has no workaround for it. Such bugs exist in older versions, and the SDK makes no attempt to cover every one of them. A project that pinned an earlier release in its Maven or Gradle config would move to a newer one. The dependency to upgrade is Jackson, which handles the SDK's JSON serialization and deserialization.